An operations agent has two jobs. Its health check pings twenty-five servers at once, and cached input keeps being reused. Its database migration runs one command, reads the output and picks the next, and after a long run the cache is missed without any warning.

The difference lies in how the Claude API counts positions for prompt caching. Each `cache_control` breakpoint looks back at most 20 positions for an earlier entry. A run of consecutive `tool_use` blocks (the tool calls) counts as one position, and a run of consecutive `tool_result` blocks (their outputs) counts as one too, so twenty-five parallel pings stay well inside the window. Sequential calls alternate with their results and do not collapse, so a long loop can exceed 20 positions, as can many text or image blocks. For the migration, place an intermediate breakpoint every ~15 positions.